**Before leaving your desk: keep Claude Desktop running**

To send Claude a browsing task later from your phone or from the web, leave the Claude Desktop app open on your computer with an internet connection. That's the readiness requirement when your preferred browser is the one bundled with the desktop app, which is called the built-in browser.